**Decision guide: models for a RAG pipeline built on Claude**

A retrieval augmented generation (RAG) pipeline uses an embedding model to find relevant passages and a Claude model to write an answer from them. The points below come from the evaluation recorded in the Claude Cookbook RAG guide of July 2, 2024, so the model comparisons describe the lineup at that date.

*When response time is the constraint.* Pick a Claude model that balances speed against capabilities. Evaluate the candidates on your specific use case, and choose one that meets the latency requirement while keeping the performance the task needs. Speed alone does not settle the choice. As of that July 2024 evaluation, the Claude model with the fastest comparative latency was Claude 3 Haiku, which was also the model that generated answers in the guide's recorded run.

*When answers depend on a lot of retrieved material.* Look at the context window. Its size determines how much retrieved information the model can actually use. A larger context window allows better use of retrieved content, and that in turn affects the quality of the generated response.

*When you are weighing embedding models.* The guide's own pipeline takes its embeddings from Voyage AI. One Voyage AI model that came up in the evaluation was `voyage-code-2`. Voyage AI stated that it offers 17% better performance than alternatives and that it achieves state-of-the-art results on general-purpose corpora. Both claims are Voyage AI's own, as reported in July 2024.